A research engineer asks Claude Code to read a vendor's status site, and the session seems to hang whenever that site accepts the connection but sends nothing back. The tool involved is WebFetch, which Claude Code uses to fetch web pages. Claude Code 2.1.336, released December 3, 2026, improved WebFetch so that it abandons a site after 30 seconds of receiving no data, where it had previously waited a minute or more.

Her internal wiki, however, can stay silent for a long time before it responds. The environment variable `CLAUDE_CODE_WEBFETCH_SILENCE_MS` adjusts that silence limit, and a value of 0 switches it off entirely:

```bash
export CLAUDE_CODE_WEBFETCH_SILENCE_MS=0
```

She can confirm that her installation is 2.1.336 or later with `claude --version`.